Moving token handling into its own class, a developer on an orchestra's rehearsal-scheduling app has to write the import block by hand and needs to know which packages hold which types.

Vault code for Claude Managed Agents, where a vault stores MCP server credentials, draws on two beta packages of the Anthropic Java SDK. `VaultCreateParams` is in `com.anthropic.models.beta.vaults`. The credential types are in the subpackage `com.anthropic.models.beta.vaults.credentials`: the create and update params plus four MCP OAuth classes.

```java
import com.anthropic.models.beta.vaults.VaultCreateParams;
import com.anthropic.models.beta.vaults.credentials.CredentialCreateParams;
import com.anthropic.models.beta.vaults.credentials.CredentialUpdateParams;
import com.anthropic.models.beta.vaults.credentials.BetaManagedAgentsMcpOAuthCreateParams;
import com.anthropic.models.beta.vaults.credentials.BetaManagedAgentsMcpOAuthRefreshParams;
import com.anthropic.models.beta.vaults.credentials.BetaManagedAgentsMcpOAuthUpdateParams;
import com.anthropic.models.beta.vaults.credentials.BetaManagedAgentsMcpOAuthRefreshUpdateParams;
```

The packages mirror the client calls, where `vaults()` handles vaults and `vaults().credentials()` handles their contents. Setting vault metadata also needs `com.anthropic.core.JsonValue`, and setting a token expiry needs `java.time.OffsetDateTime`.